With the Bloomberg Law plugin for Claude, users can search federal and state court dockets across six things: cases, parties, courts, judges, filings, and keywords. The plugin, listed in the Claude marketplace, works by connecting Claude to Bloomberg Law MCP. Its tools include one named `BLAW__docket_search`.